**Inherited an old MCP tunnel in our Claude Enterprise org and want to delete it. Any way to tell whether it dates from the research preview, and does that matter?**

It matters, and the tunnel's page in claude.ai tells you. Look for any one of these signs:

- a **Beta** badge on the page
- the label **Beta token**
- no **Connect tokens** section

Any of them marks a research preview tunnel. In that case, read the "Upgrading from research preview" guidance before you begin removing it. Check this first rather than partway through, since removal of a Claude Enterprise MCP tunnel is permanent and its archive step has an Owner revoke tokens under **Connect tokens** and **Setup tokens**.